For a later session or a different agent to pick up a project at an exact next action, the working state has to be saved first. The XMemo plugin for Claude, which provides a user-owned memory shared across AI tools, handles this by storing a single verified working checkpoint for the current project and overwriting the earlier one. The skill that does it is named `checkpoint`.